A first-time contributor has added an optional feature to the Anthropic SDK for Go and wants to know what a reviewer will hold against his pull request (PR) besides outright bugs.

The `REVIEW.md` file in anthropics/anthropic-sdk-go names three things he can check himself, each reported as Important. The first is any violation of the repository's `CLAUDE.md` file, and the reviewer is told to quote the rule that was broken. The second is a new public name, parameter or option that the PR description does not list, so every addition to the public surface should appear in his description. The third is a behavior change that still applies with the PR's feature switched off. If his code alters what the SDK does even when nobody turns the feature on, the reviewer reports it.